**USAFacts Government Data Connector: named topics compared with suggested prompts**

The Claude marketplace listing for the USAFacts Government Data Connector, which connects Claude to government data, shows its subject matter in two ways. It names five example topics, and it offers five starter prompts. The two lists overlap but do not match exactly.

| Subject | Named as a topic? | What the suggested prompt asks |
|---|---|---|
| National debt | Yes | What the debt is and how fast it is growing |
| Unemployment | Yes | How the user's state compares to the national rate |
| Inflation | Yes | Whether rent, groceries or something else is driving it right now |
| Federal spending | Yes | Where it goes and which agencies spend the most |
| Housing | Yes | No prompt of its own |
| State population | No | How the population of the user's state is changing |

Four subjects appear in both lists: the national debt, unemployment, inflation and federal spending. Housing is among the named topics but has no dedicated starter question, although rent is mentioned in the inflation prompt as one possible driver. Population runs the other way, appearing as a starter question without being one of the five named topics. The listing introduces its topics with the words "topics like", so the five are examples.

Alongside the topics and prompts, the listing names the connector's tools. It provides four of them: `list_sources`, `get_source`, `get_source_tools` and `call_source_tool`.